**How large an approval policy can grow before it is refused**

A file over 448 KiB is refused, and so is one holding more than 512 rules or more than 512 locals. Within a rule, the ceiling is 256 patterns (`"!"` exclusions are not counted) and 16 overrides, with 128 overrides allowed across the whole file. No list may pass 1,024 entries. Text has caps as well: 1,000 characters for a `purpose`, and 4,096 characters with eight levels of parentheses for a condition. These limits apply to each Claude Approvals policy file, `.claude/approvals.yml`.